SEP-2640, the Model Context Protocol (MCP) Skills Extension created 2026-04-23, is backward compatible on both sides of a connection. The extension exposes each file of a skill directory as an MCP resource, conventionally under the `skill://` URI scheme. A server that does not implement the extension simply exposes no `skill://` resources, and existing clients are unaffected. A client that does not implement it sees `skill://` resources as ordinary resources, which is what they are.